Ravi, a freelance web developer, is about to start a five-hour code migration on a client's VM. The Claude app on his laptop is due for an update, and he figures he can install it later while the job runs, since the work happens on another machine.

The order should be reversed. His job runs in a Claude Desktop SSH session, in which Claude Code runs on the remote VM and Desktop connects to it from his laptop. Desktop can't always reconnect to a task that was running when it updated. Updating midway could therefore leave him unable to get back to the migration.

Ravi should update Claude Desktop first, then open the SSH session and send the long task. The same order applies to any long task that he plans to leave running on a remote machine.